**I saw Melio in the Claude marketplace. That's a personal budgeting app for consumers, right?**

No, Melio is aimed at businesses. Its Claude marketplace listing describes Melio as a Xero company that serves U.S. small businesses and accounting firms. The jobs it names are paying bills, getting paid, and managing cash flow. The same listing says Melio is "Trusted by over 100,000 businesses," which is the listing's own claim about Melio's customer base. The Melio plugin for Claude follows that business focus: it deals with vendor bills, payments, and payment approvals in a connected Melio account.